A new hire at a drone photography studio reasons that since the scheduling agent's in-house functions run on the studio's own machines, a finished session leaves nothing behind. Then she finds last month's conversations still there.

Those functions are custom tools served from a Claude Managed Agents self-hosted sandbox. Sessions are stateful resources, so their transcripts persist until you delete them. To get rid of the old transcripts, the studio has to delete them.

The feature is also not eligible for zero data retention (ZDR). The single exception is self-hosted Managed Agents under Legacy ZDR.

Two more conditions belong in her notes. Serving custom tools this way is in beta on the Claude API and on Claude Platform on AWS, and the beta header is `managed-agents-2026-04-01`.